The maximum request size for the Messages API and the Token Counting API is 128 MB on the first-party Claude API. Anthropic raised the limit on October 28, 2026, from its earlier value of 32 MB. The increase was announced for those two APIs, and specifically for requests sent to the first-party Claude API.